**Six Misconceptions About Deploying MCP Tunnels with Docker Compose**

**"Any account can start today."** MCP tunnels on Claude Platform are in research preview. Access is requested through the form at https://claude.com/form/mcp-tunnels.

**"The stack needs several machines."** One host with Docker and Docker Compose is what the install targets. Replicating that configuration onto further hosts is an option for availability.

**"Workload Identity Federation is mandatory."** It is the recommended way for a host to authenticate to the Tunnels API, and it is known as programmatic access, but manual provisioning also exists. Programmatic access works only where the host has an OIDC identity provider such as SPIFFE or a cloud VM metadata server. A machine lacking one follows the flow without programmatic access.

**"Manual provisioning just means pasting a token."** The token is one of three tasks. With programmatic access, the setup component fetches the tunnel token, generates a certificate authority (CA) plus a server certificate, and registers the CA with Anthropic. In the manual flow the operator handles each of these, always beginning with a tunnel created in the Claude Console, and the host needs `openssl` 1.1.1 or later.

**"A tunnel accepts as many certificates as I register."** Two active certificates is the cap. The setup component issues a fresh CA only if `data/` is empty or `TUNNEL_ID` differs from before. Should both slots be occupied at that moment, one certificate has to be revoked in the Console first.

**"Allowing HTTPS out is enough."** TCP 443 to `api.anthropic.com` is only part of it. The host also needs outbound port 7844 to the tunnel edge over TCP as well as UDP, and it must reach each MCP server at the address given under `routes` in the proxy config.